**Will long Claude Haiku 4.5 sessions survive a rollback to 0.16.x?**

*Some of our Claude Haiku 4.5 sessions on self-hosted Claude Managed Agents 0.20.0 have built up huge histories and are midway through work. Can they pick up again after we return to 0.16.x?*

Only count on that work if it's done before you go back. On release 0.16.x or earlier, a Claude Haiku 4.5 session whose history exceeds 200,000 tokens ends permanently the next time it takes a turn.

While 0.20.0 is still up, identify your long Claude Haiku 4.5 sessions and complete any task that you need from them. Redeploy the old release after that. This particular warning concerns returns to 0.16.x or earlier.